**Q: Gateway buffering breaks our long streamed replies (self-hosted Claude Managed Agents). Fix the gateway or stop streaming?**

Fix the gateway first. Disabling buffering in the model gateway is the preferred remedy, because buffering is the cause: a reply held past `limits.stream_idle_timeout` (5 minutes by default) makes the server retry until the turn fails, and each attempt might be billed.

Stop streaming only when you can't disable buffering. That route takes more work. You raise the read timeouts of the gateway and its proxies to match `limits.model_call_timeout` (20 minutes by default). If you use another provider, you remove settings that `gateway` doesn't accept, such as `inference.model_fallback`, or the server won't start, and then switch to the `gateway` provider. Finally, you set `inference.gateway.streaming` to `false` and apply the change.